# Timeline: From Pre-Close to T+2 in the close-management Checklist

The close-management skill in the finance plugin of Anthropic's knowledge-work-plugins repository lays out a month-end close as a pre-close phase plus five close days, T+1 through T+5. This timeline covers the first three stages. AP means accounts payable and AR means accounts receivable.

**Last 2-3 business days of the month (pre-close).** The close calendar and deadline reminders go to all contributors. Cut-off procedures are confirmed with AP, AR, payroll and treasury, and the ERP, payroll and banking sub-systems are checked for normal processing. A preliminary bank reconciliation covers everything except last-day activity. The team reviews open purchase orders for potential accruals, confirms that the payroll schedule fits the close timeline, and gathers information on known unusual transactions.

**T+1, the first business day after month-end.** All sub-ledger modules are confirmed as having finished period-end processing. AP accruals are run for goods and services received but not invoiced. Payroll entries are posted, with a payroll accrual if the pay period straddles month-end. Cash receipts and disbursements are recorded through month-end, and intercompany transactions are posted and confirmed with counterparties. The bank reconciliation is completed with the final bank statement. Fixed asset depreciation and prepaid expense amortization finish the list.

**T+2.** Revenue recognition entries and deferred revenue adjustments are completed, and all remaining accrual journal entries are posted. Both the AR and AP subledger reconciliations are finished. Inventory adjustments are recorded if applicable, and FX (foreign exchange) revaluation entries are posted for foreign currency balances. Balance sheet account reconciliations begin on this day.

Three close days remain after T+2. The checklist places the soft close on T+4 and the hard close on T+5.